**Four anti-patterns in hill-climbing bookkeeping**

Eval hill-climbing (`/claude-api hillclimb`) keeps the history of a Claude-powered app's improvement rounds on disk, and a report generator reads that directory directly. The habits below put a value in the wrong hands.

**Typing in the harness hash.** The loop's state file, `_state.json`, lists the eval's harness files and has a hash beside them:

```json
"harness_paths": ["eval/run-eval.mjs", "eval/grade.mjs"]
```

The neighbouring `harness_sha` belongs to the eval runner, which writes it when invoked with `--approve-harness`. Editing it by hand is never acceptable.

**Exporting the score history from the runner.** `trajectory/scores.tsv` is report-builder output. Full builder or lite, the calculation over the `results.jsonl` files is the same, which is what keeps the file from diverging from the per-case results. A runner has no part in writing it.

**Storing averages in the variant header.** Pass rates and means do not go in a round's `summary.json`; the report works them out again from `results.jsonl`. Use the header, if at all, for descriptive keys such as `description` ("Enable web_search tool"), `suspicious` ("val lift not replicated on a second seed") and `target`, whose permitted values are `system_prompt`, `skill`, `tools` and `code`.

**Copying the model name from config.** Each `results.jsonl` row has a `model` key, and cost is derived from that key together with the row's `usage`. Take the name from the API response. A name lifted from app configuration can leave the previous model's rate in the derived cost after a swap.